A scheduled task in the cloud may stall waiting for approval, or complete without a Microsoft 365 connector tool, when that tool is on Always ask. The opposite outcome is Claude using the tool with nobody consulted, which can happen in a Claude Code routine, in a cloud scheduled task set to "Automatically approve", and in "Automatically approve" mode generally. The tool setting under which Claude may act that way is Always allow.